A tutoring-app vendor serves several school networks through Claude Platform. One network has sent the details of its own bucket, and the developer thinks of connecting the bucket today and marking whose it is next week, once things are quieter.

With Enterprise Frontier Safeguards (EFS), in beta, that order doesn't work. The customer's user profile has to be set at the moment the bucket is connected, because it can't be added later. Leaving it off has a real cost: without the profile, other customers' data can end up in that bucket.

In the Claude Console, the developer selects **Use this storage destination exclusively for one of your customers** and the network's user profile in the **Connect storage** dialog box. With the Admin API, the developer includes `user_profile_id` in the `POST /v1/organizations/external_storage` request that registers the bucket.